A nurse on night shifts follows the market at odd hours. When she gets home she wants to know whether trading is open, where prices stand, how the day went and what the headlines say, ideally all from within Claude.

The Clear Street plugin in the Claude marketplace lists market data and news tools whose names match those questions. `get_market_hours` and `get_clock` concern timing. `get_market_data_snapshot` and `get_market_data_daily_summary` concern market data, one as a snapshot and one as a daily summary. `get_news` concerns news. Together they correspond to the listing's claim that Clear Street MCP provides "real time market data and finance news" alongside a user's Clear Street account information. She can add the plugin from claude.com/marketplace/plugins/clearstreet using "Add to Claude."